The per-variant contract of the claude-api skill's eval report builder sorts the files of a variant directory into three scopes. A variant is one version of the Claude app, stored in `baseline` or `v<N>`. Every variant needs `results.jsonl` and `traces/<id>_rep<k>.json`. Non-baseline variants also carry `change.md`, `change.patch` and a before/after snapshot pair (`<name>.before.<ext>` with `<name>.<ext>`) for each edited file. The last file, `summary.json`, is optional.